**If my token estimate is well under Claude's context window, the request is guaranteed to fit, correct? It's a few hundred product photos.**

That isn't guaranteed. The Claude API has request size limits that are separate from the context window's token limit, and a request carrying many images or large documents can reach the size limits first. A token estimate tells you about the window only. There is also a cap on the count: one request can include up to 600 images or PDF pages, or 100 on a model with a 200k-token context window. For a big photo batch, check tokens, image count and request size.